A usage limit, an error or a turn limit can stop a worker in the middle of writing, leaving a file that holds text but no complete answer. To separate such files from completed ones, each worker is asked to close its file with `=== END OF ANSWER {Q} ===`, where {Q} is the stem of its query, such as round2_q3. Looking for that marker falls to the bookkeeping script and not to the session orchestrating the run. The mechanism is part of `/math-proof:siege` in the math-proof plugin for Claude Code.